# Questions and answers: approvals in a Claude Managed Agents Python client

**Which loop should an approval flow be built on?**
Python offers two patterns for handling custom tools, the tools your own code executes. One is a simple synchronous loop over `client.beta.sessions.events.stream(session.id)`, and the other is Anthropic's longer reference custom tool loop. When real users depend on the client and a call can need approval or take over 325 seconds, begin with the reference loop.

**My simple loop never prompts for built-in or MCP tools. Why?**
Its only tool case is `agent.custom_tool_use`, where it branches on `evaluated_permission`. Built-in and MCP tools need their own `ask` branch added to that loop.

**Does the reference loop require that the approval come from my process?**
No. A decision is a `user.tool_confirmation` event whose `result` is `"allow"` or `"deny"`, and the loop accepts the first processed one for a call regardless of its sender. A second client can approve, and so can an earlier run of the same process. If your prompt is still waiting when an allow is processed, the allow ends that prompt.

**Could a script approve itself, then?**
Yes, if it can use an API key, a Claude API access token or a self-hosted worker's cloud credentials. Any of these lets it send the confirmation for its own call, so keep all three out of its reach.

**What if those credentials cannot be isolated?**
Stop treating the event alone as proof of consent. Record your user's answer first, send the confirmation second, and execute an `ask` call only when your record allows it. An allow sent by a script then has no matching record, and the tool does not run.